**Which parts of EFS bucket onboarding on Claude Platform are scriptable, and which part needs a trip to the Console?**

Three actions go through the Admin API: registering your bucket, activating it, and attaching it. The setup file is the exception, and you get it from the Claude Console even when you take the API route. So if you're building a pipeline to configure customer-owned storage (a bucket in your own cloud account) for Enterprise Frontier Safeguards (EFS) on Claude Platform, include a Console step for that file alongside the Admin API calls. EFS is in beta.